A marketing agency's staff link Google Drive to Claude and share briefs in Slack. The developer running the agency's screening server sees Claude discuss a brief that never appeared in the server's logs.

File checks, an Inference hooks beta for Claude Enterprise organizations, act on files that members upload on claude.ai. Content that arrives another way isn't checked, or isn't always checked, by the AI security server. That includes:

- Files that Claude fetches or sends through a connector
- Files that Claude moves from a linked computer
- Text that syncs from a connected source, such as Google Drive
- Files from Slack, Microsoft Teams, Discord or email
- Meeting content

Connectors have one covered case: a file that the member attaches from a connector and that is stored as a file, such as an image. The developer should ask how the brief arrived before treating the missing log entry as a fault.